While testing a beekeeping advice agent, a developer let it save pages of garbled sensor output into its notes. The note has since been fixed, but the junk still fills the history screen. The developer wants that text gone, yet wants the entry to keep showing who wrote it and when.

Notes like these live in a Claude Managed Agents memory store, where every change leaves a snapshot called a memory version. RedactMemoryVersion clears a snapshot's text while preserving its actor and timestamps:

```http
POST /v1/memory_stores/{memory_store_id}/memory_versions/{version_id}/redact
anthropic-version: 2026-10-21
anthropic-beta: agent-memory-2026-07-22
x-api-key: <key>
```

The hash, size and path are cleared along with the text. Memory store endpoints are in beta and use `agent-memory-2026-07-22`; adding `managed-agents-2026-04-01` to the same request returns a 400. Redaction also works on an archived store.